Losing a workspace, service account, federation rule, or skill to a stray destroy or replacement is something the Anthropic Terraform provider prevents out of the box by stopping with an error. Importing the resource gives the same safeguard, as does having created it under an older build of the provider. The control is `deletion_protection`, which is `true` unless changed. Look for it in the Terraform Registry entries for `anthropic_workspace`, `anthropic_service_account`, `anthropic_federation_rule`, `anthropic_skill`, and other types that have it.